A knowledge base that Claude builds up over many conversations can be part of an application whether its requests go to Anthropic directly or through a cloud provider. Microsoft Foundry, the Google managed and Anthropic managed versions of Claude Models on Google Cloud, Claude Platform on AWS, Amazon Bedrock (bedrock-runtime), Amazon Bedrock and the Claude API all offer the capability, each via the Messages API and with every model. The capability is the memory tool, a stable client-side tool for storing and retrieving files.